Transcript content for a local session (one run on a user's machine) is occasionally out of reach for a short while in the Compliance API. Backing off exponentially and repeating the request with the same `page` value is the normal response, because the failed call delivered no data. If the organization uses a customer-managed encryption key that cannot decrypt the content, however, the failure lasts until the key can be used again. Both situations produce the same 503 `overloaded_error`: "Captured content is temporarily unavailable. Try again shortly."